**The "Download" button for created files on Claude Mobile**

"Download" on Claude Mobile (Claude for iOS and Claude for Android) opens a file that Claude made with code execution and file creation, the capability that generates spreadsheets, presentations, Word documents and PDFs in a chat. Tapping it opens the file in one of two places: the system preview or a separate app. A .docx file, for example, may open in the Word app.